`EmitBuffer` configures the in-memory ring buffer that serves `events/poll` for emit-only event types in the example Python server SDK of SEP-3415 (MCP Events Extension, non-normative appendix, created 2026-10-05). It is passed to `MCPServer` as `emit_buffer`. `max_age` sets how long events are retained, and `max_events` caps the count per event type.

```python
server = MCPServer(
    emit_buffer=EmitBuffer(
        max_age=timedelta(minutes=10),
        max_events=10_000,
    ),
)
```